**A nightly job with nobody to ask**

A deployment script runs overnight, and the agent requests a tool whose `evaluated_permission` is `ask`. No person is there to decide, so the client's approval function should refuse. The Python reference client for Claude Managed Agents async tools takes the same position when its approval code crashes: it catches the exception and refuses the call. Whichever way the decision goes, it reaches the session as a `user.tool_confirmation` event that names the call and sets `result` to `"deny"` or `"allow"`.

```python
refusal = {"type": "user.tool_confirmation", "tool_use_id": call.id, "result": "deny"}
client.beta.sessions.events.send(session.id, events=[refusal])
```